# Decision Guide: Which Jira Agile Call Moves or Changes an Issue's Place?

The Jira Agile API, under `/rest/agile/1.0/` on Jira Cloud, uses a different endpoint for each kind of placement. This guide follows the Jira API reference in the jira-api skill of Anthropic's claude-tag-plugins repository.

**Should the issue join a sprint?** Use `POST /rest/agile/1.0/sprint/{id}/issue` with a body like `{"issues":["PROJ-1","PROJ-2"]}`. The limit is 50 issues per request.

**Does the sprint not exist yet?** Create it with `POST /rest/agile/1.0/sprint`, supplying `originBoardId`, `name`, `startDate`, `endDate` and `goal`. Later edits go through `PUT /rest/agile/1.0/sprint/{id}`, whose body carries `name`, `startDate`, `endDate`, `goal` and a `state` of `active` or `closed`.

**Should the issue sit in the backlog?** Send an `issues` list to `POST /rest/agile/1.0/backlog/issue`. The backlog is the set of issues that are not in a sprint.

**Should the issue belong to an epic?** `POST /rest/agile/1.0/epic/{idOrKey}/issue` moves issues into the epic named in the path.

**Should the issue have no epic?** Replace the epic identifier with the word `none`: `POST /rest/agile/1.0/epic/none/issue` removes issues from their epics.

**Is only the order wrong?** Re-rank with `PUT /rest/agile/1.0/issue/rank`. This body puts `PROJ-2` before `PROJ-1`:

```json
{"issues":["PROJ-2"],"rankBeforeIssue":"PROJ-1"}
```

**Is the estimate wrong?** Story points are handled by `/rest/agile/1.0/issue/{idOrKey}/estimation`, which takes a `boardId` parameter. `GET` reads the value and `PUT` writes it, with the number given as a string, as in `{"value":"5"}`.